**I'm new to this. I put some skills in a subfolder of my repo and Claude Code doesn't pick them up when I launch from the top. What am I missing?**

Check whether the Bash sandbox is on. Claude Code 2.1.319 changed nested skill loading, meaning the loading of skills kept in `.claude/skills` folders below the folder you started in. With the Bash sandbox on, those skills load only if you start Claude Code there or `/cd` there.

That leaves you two options: launch Claude Code from the subfolder that holds the skills, or use the `/cd` command to move there during the session. The restriction in this release is tied to the Bash sandbox being on.